Amateur astronomers query an observation archive through an agent, and two complaints keep recurring. Broad searches come back as failures, and on some nights the agent has no archive tools at all.

The archive is connected as an MCP server to a self-hosted Claude Managed Agents server, and each complaint matches a known pitfall of MCP tools in that setup.

The first concerns size. An MCP tool result over the 8 MiB limit is refused, and the model reads an error in place of the data. Narrow the queries so that each result stays within 8 MiB.

The second concerns connections. Some failed MCP connections aren't retried, so tools that are missing can stay missing. Getting them back might take a new session.